A plugin version that members cannot get because of its content-scan result can still be examined by an administrator of the Claude Enterprise organization. The Plugins API does not gate archive downloads on the scan, and it serves the stored `.zip` without modification. This also lets you take an earlier archive and submit it as-is as a fresh version, under two conditions: the plugin is organization-owned in a `manual` marketplace, and the archive meets the current upload requirements. The download is `GET /v1/organizations/plugins/{plugin_id}/versions/{version}/content`.